**Our tests compare Claude Sonnet 5.6's pre-tool remarks against fixed strings, and they keep failing. Is that a bug?**

The tests expect a consistency that the Messages API doesn't promise. When Claude Sonnet 5.6, like other Claude models under `tool_choice` `auto`, explains a tool call in a `text` block, it might use various phrasings and approaches. Treat that block as you would any assistant-generated text, and don't build logic on particular formatting conventions. To detect a call, check for a `tool_use` block, which carries the tool's `name` and `input`. You can influence the style and content of the commentary through the system prompt and by including `<examples>` in your prompts, but that guides the wording and doesn't make it safe to match exactly.